A comic-book translation studio switches Claude models often and doesn't want its request traces to go dark after an upgrade. The developer needs a list to check against before each switch.

OpenTelemetry export, which sends Claude API spans to an observability platform, supports these models:

- **Opus:** `claude-opus-5-6`, `claude-opus-5-5`, `claude-opus-5`, `claude-opus-4-8`, `claude-opus-4-7`, `claude-opus-4-6`, `claude-opus-4-5-20251101`
- **Sonnet:** `claude-sonnet-5-6`, `claude-sonnet-5-5`, `claude-sonnet-5`, `claude-sonnet-4-6`
- **Haiku:** `claude-haiku-5-5`, `claude-haiku-4-5-20251001`
- **Fable:** `claude-fable-5-2`, `claude-fable-5-1`, `claude-fable-5`
- **Mythos:** `claude-mythos-5-2`, `claude-mythos-5-1`, `claude-mythos-5`, `claude-mythos-preview`

The studio's planned move from `claude-sonnet-4-6` to `claude-sonnet-5-6` stays within the list. The feature is stable on the Claude API, Claude Platform on AWS, and Claude Models on Google Cloud (Anthropic managed).